`refusal` is a Claude API `stop_reason` that ends a streaming tool loop. A refusal can cut a `tool_use` block off in the middle of its input, so none of that turn's tools should ever run. With the beta tool runner in the TypeScript SDK (`@anthropic-ai/sdk`), read the turn's final message and break out of the outer loop. Releases before 0.121.0 would otherwise run the turn's tools anyway.

```typescript
for await (const messageStream of runner) {
  const message = await messageStream.finalMessage();
  if (message.stop_reason === "refusal") break;
}
```